**Q: Someone emails me a spreadsheet with a request in the message body. When I open the attachment, do I need to paste their request in for Claude?**

There is no need to. With Claude for Outlook, when you open an email attachment in Word or Excel, Claude already knows what the sender asked for. This fits the design of Claude for Microsoft 365, which keeps the full context of one conversation as Claude moves between Outlook, Word, Excel and PowerPoint. In your case, you would open the attached spreadsheet in Excel and carry on from the sender's request without restating it. Claude for Outlook was released as a public beta for all paid plans.